A lawyer who needs the assignment language or license scope of a contract checked has a dedicated tool in Anthropic's anthropics/claude-for-legal repository. The same tool applies whenever an agreement containing IP provisions is pasted or attached, and to IP terms in employment, consulting, SOW (statement of work), vendor and licensing deals. The clauses covered are those on assignment, ownership, license grants, warranties and indemnities. That tool is the `ip-clause-review` skill, which belongs to the ip-legal (IP Counsel) plugin.